# Self-test: five finished turns from a streaming tool runner

Each item describes a `message` returned by `await messageStream.finalMessage()` inside the outer loop of a TypeScript tool runner, created with `client.beta.messages.toolRunner` and `stream: true`. The runner is the `@anthropic-ai/sdk` helper that executes tools between Claude's turns. Decide what the loop should do, then compare with the answers. `hasToolUse` stands for `message.content.some((b) => b.type === "tool_use")`.

1. `stop_reason` is `"refusal"` and `hasToolUse` is true.
2. `stop_reason` is `"end_turn"`, `hasToolUse` is true, and a fallback occurred after a model refused.
3. `stop_reason` is `"pause_turn"`, `hasToolUse` is true, and the SDK is version 0.121.0.
4. `stop_reason` is `"max_tokens"` and the message holds only text.
5. `stop_reason` is `"schema_enforcement_failed"`.

## Answers

**1. Break.** A refusal can sever a `tool_use` block partway through its input, so none of that turn's tools may run: `if (message.stop_reason === "refusal") break;`

**2. Break as well.** The tool call left in the message can belong to the model that refused. The guard is `if (hasToolUse && message.stop_reason === "end_turn") break;`, which leaves the tools unexecuted.

**3. Do nothing.** From 0.121.0 onward the runner resumes a paused turn on its own. Treating `pause_turn` as a truncated tool input would abort a turn that the runner was about to continue.

**4. Let the loop finish.** With no `tool_use` block there is nothing to execute, and the cut-off text is what the runner returns as the final message.

**5. Stop without retrying.** The output never matched the schema. The comparison is written with a cast:

```typescript
class TruncatedToolInput extends Error {}

if ((message.stop_reason as string) === "schema_enforcement_failed") {
  throw new TruncatedToolInput("output never matched the schema");
}
```

The enclosing `catch` must rethrow that custom error so that retry logic does not re-issue the turn.